Tomás has created a Cloud KMS key for his game-dialogue tool, which serves Claude to studios from Google Cloud, and now asks who must be allowed to use it.

His platform is adopting Enterprise Frontier Safeguards (EFS), a beta feature (Preview on Google Cloud) that stores encrypted records of prompts and responses in his own bucket. When a platform brings its own optional key, the EFS key service needs two roles on it: `roles/cloudkms.cryptoKeyEncrypterDecrypter` and `roles/cloudkms.viewer`. These commands grant both for the `us` region:

```bash
gcloud kms keys add-iam-policy-binding KEY \
  --project=KEY_PROJECT_ID --keyring=KEY_RING --location=LOCATION \
  --member=serviceAccount:cmek-service@pinnacle-antfort-ar-us.iam.gserviceaccount.com \
  --role=roles/cloudkms.cryptoKeyEncrypterDecrypter

gcloud kms keys add-iam-policy-binding KEY \
  --project=KEY_PROJECT_ID --keyring=KEY_RING --location=LOCATION \
  --member=serviceAccount:cmek-service@pinnacle-antfort-ar-us.iam.gserviceaccount.com \
  --role=roles/cloudkms.viewer
```

The service account address differs by region. For every region the key serves, Tomás runs both commands with `ar-us`, `ar-eu`, or `ar-global` in the address. A key serving `us` and `global` therefore takes four commands.